Writing assistance in the Claude apps makes efficient use of your plan's message allocation when you outline three things comprehensively: the requirements, the target audience and the key points. The message allocation is the number of messages you can send, which differs from one Claude plan to another. A thorough outline gives Claude the context to understand what you need and avoids the vague requests that may require clarification.